**I assumed the Agent SDK always needs to be told where Claude Code lives, so I hard-coded a path, and now it won't launch. Do I have to find the right path?**

Only if you actually need a custom one. The Claude Agent SDK can locate a Claude Code CLI by itself, and it prefers the copy bundled with the SDK.

When your custom path is what's causing the launch failure and nothing requires it, delete the setting. In Python, remove `cli_path` from `ClaudeAgentOptions`. In TypeScript, remove the `pathToClaudeCodeExecutable` option. The SDK then finds a CLI on its own.

If you do need a custom path, keep it, but confirm that it points at the `claude` executable itself and that the file has execute permission.